The MCP tunnel proxy in Claude Enterprise performs no authentication of whoever calls it, and the tunnel doesn't authenticate to your MCP servers either. As a result, any process able to reach the proxy can reach those servers, including a process in your own network. Require OAuth on each MCP server, following the [MCP authorization specification](https://modelcontextprotocol.io/specification/2025-11-25/basic/authorization). Also check whether you need to set up OAuth sign-in through the tunnel.